**Only 20 telemetry destinations came back from the Claude API. We have more than that. Is the list capped?**

Twenty is the default page size, so nothing is missing. The beta List Telemetry Destinations endpoint, `GET /v1/organizations/telemetry_destinations`, takes an optional `limit` query parameter that sets how many destinations come back per page. It accepts any value between 1 and 1,000, and it falls back to 20 when you omit it.

To get bigger pages, raise it:

```bash
curl "https://api.anthropic.com/v1/organizations/telemetry_destinations?limit=1000" \
    -H 'anthropic-version: 2026-10-21' \
    -H "Authorization: Bearer $ANTHROPIC_API_KEY"
```

Whatever page size you choose, check `next_page` in the response. A non-null value is the cursor for the following page, which you pass as `page`.